**Q: We're shipping something unlike anything our legal team has reviewed before. I assume the launch-review skill in product-legal just picks the closest pattern from our calibration table and rates it that way?**

No. The launch-review skill, part of the product-legal plugin in Anthropic's claude-for-legal repository, treats a finding that is not in the company's calibration table as novel. The calibration table lists the patterns that are usually FYI, usually require work or usually block at that company. When a finding falls outside those patterns, Claude is instructed to state that explicitly, in these words: "This doesn't match any pattern in the calibration — needs a human call." The severity of a novel finding is therefore left to a person.